# Troubleshooting: Update Compliance Settings on the Claude API

These entries cover `POST /v1/organizations/compliance_settings`, the Claude API endpoint whose `state` parameter enables or disables an organization's Compliance API.

## Where is the error code?

Look at `error.details.error_code` in the response body. Two codes are specific to this endpoint:

| Code | HTTP status |
|---|---|
| `compliance_api_in_use` | 400 |
| `sandbox_egress_restricted` | 403 |

The general HTTP errors of the Claude API can also be returned, so a failed call will not always carry one of these two codes.

## A disable request fails with 400 and `compliance_api_in_use`

**Cause:** the request would turn the Compliance API off, but the organization has a feature that requires it, so the request was refused.

**What to do:** read the error message, which says which feature depends on the Compliance API. Contact Anthropic support for help.

## The request succeeded but nothing changed

**Cause:** the `state` you sent was already the current value. Such a request succeeds and leaves the resource as it was. Sending `enabled` to an organization that is already enabled, or `disabled` to one that is already disabled, is not an error.

## The Compliance API is off and you suspect automated provisioning

Rule that explanation out and look elsewhere. Automated provisioning never disables compliance settings.